Some failed notifications from Zoom show up again in Samir's logs and others never do. As the support analyst for a recruiting firm's interview-scheduling tool, he wants to know what separates the two groups.

The webhook server example in the Zoom plugin (anthropics/knowledge-work-plugins) says the outcome of the delivery decides it. Zoom retries a webhook delivery for HTTP status codes of 500 or above and for network errors such as connection refused or timeout. Zoom does not retry for status codes 200-299 (success), 300-399 (redirects) or 400-499 (client errors).

Samir can therefore sort his logs by status. In the example's own server, a thrown error produces 500 Internal Server Error, which falls in the retried range. A failed signature check produces 401 Unauthorized, a client error that Zoom does not send again. A redirect from his server also brings no retry.